`InputResponses` is a map type in the Model Context Protocol (MCP) 2026-07-28 schema that holds a client's responses to server-initiated requests. Its keys correspond to those of the `InputRequests` map, which lists the requests the client must fulfill under server-assigned identifiers. Each value is the client's result for the matching request. A request keyed `github_login`, for instance, is answered under `github_login`.